Yuki manages sales for a translation agency with hundreds of HubSpot prospects, many carrying notes. Reading every note would mean a large number of requests, and she wonders which ones get checked.

To avoid flooding the API, the lead-triage skill in Anthropic's small-business plugin works in stages. It first gives every lead a provisional score without the note-keyword signal. It then fetches notes only for the top ~25 leads by provisional score, or for every lead with `num_notes` > 0 when fewer than 25 have notes. One page of notes per lead, most recent first, is enough. It scans the bodies for urgency keywords and re-scores with +15 where a keyword hits.

For leads beyond the cap, the skill tells Claude to say in the caveats that notes existed but were not fetched, rather than claim they contained nothing.